Oluwaseun administers Claude for a construction company, and his report broke because a block he expected was absent from the response. The block is `chat_cowork_unified_metrics` in List User Activity (`GET /v1/organizations/analytics/users`), available on Claude Enterprise plans with an API key scoped to `read:analytics`.

Chat and Cowork unified means Cowork's features inside claude.ai chat. Activity recorded while a member had it turned on is reported in `chat_cowork_unified_metrics`, which splits into two parts: `chat` for chat activity and `sessions` for Cowork activity. Where Chat and Cowork unified is not available, the field is omitted from the response entirely. The field is optional and may also be null, so Oluwaseun's parser should confirm it is present and non-null before reading `chat` or `sessions`.